The `thinking` parameter on Claude Opus 5 interacts with `effort`. Its `{type: "disabled"}` value is accepted by the Claude API as long as `effort` is `high` or lower, and it returns HTTP 400 once `effort` is `xhigh` or `max`. Leaving the parameter out does something different: Claude Opus 5 has thinking on by default, so the request runs with adaptive thinking and is not a no-thinking request.

```json
{"thinking": {"type": "disabled"}}
```